Overnight snowfall on a ski conditions site is normally a figure such as 12.5, but patrol reports sometimes say "trace" or "wind-scoured". The site's Ruby developer has been storing everything as text and converting it later.

A field that can hold either of two types is a union, which JSON Schema writes as `anyOf`. In structured outputs on Claude Platform, the feature that supplies a schema for Claude's reply, the Ruby SDK expresses a union as `Anthropic::UnionOf[T1, T2]` and maps it to `anyOf`:

```ruby
class SnowReport < Anthropic::BaseModel
  required :resort, String
  required :new_snow, Anthropic::UnionOf[Float, String],
           doc: "centimeters, or the patrol's wording if no figure is given"
end
```

The two types sit inside the brackets, in the position where a field's type normally goes. Passing `output_config: { format: SnowReport }` to `client.messages.create` applies the schema, and `message.parsed_output` returns the result. Structured outputs is stable and works with Claude Opus 5.6, among other supported models.